**Q: If one of the extraction subagents fails during prospect intake, that statement just gets skipped, right?**

It doesn't. The prospect-intake skill in Anthropic's Claude for Financial Advisors plugin sends one `statement-extract` subagent per file, and it tells Claude to read a file inline itself in three cases: the file's dispatch errors, the dispatch is refused because the concurrent-subagent limit is reached, or the record hasn't come back by the time Claude would otherwise end its turn. Claude works to the same per-account extraction schema that the subagents use. The skill states the rule directly: "never end your turn with a file outstanding."